**Q: Did Qonto just send every agent task to one Claude model?**

No. Qonto routed each step of its in-app AI agents' work to a model according to complexity, weighing latency, performance and cost. As Anthropic's case study on Qonto describes the setup, the agents' complex missions ran on Claude Opus 4.5 and Sonnet, while simpler steps went to smaller models, including Haiku. The assignments were not permanent: every new model release triggered fresh evals (tests of how well a model handles a given job) so that each use case stayed on the best model.